**Design note: exporting both chats and remote sessions**

An exporter for a Claude Enterprise organization pulls chats and remote sessions from the Compliance API. Remote sessions include Cowork sessions started on claude.ai web or mobile and Claude Tag sessions started in Slack. These run in Anthropic-managed cloud environments, though Claude Tag can also use a self-hosted runner pool.

**Overlap is expected.** A chat in the unified Claude experience is retrieved with the chat endpoints, and that includes the part that ran in the cloud. The remote session list also returns the sessions that such a chat continues in, with `product_surface` set to `cowork_remote`. Exporting both sources therefore captures most of that work twice.

**Both copies are kept.** Each record can hold content that the other lacks. User messages in the remote session leave out attached files and long pasted text, and they usually give no sign that such content exists. The chat lists those items in `files`.

**Collection runs in time windows.** The exporter calls `GET /v1/compliance/apps/sessions/remote` with RFC 3339 `created_at` bounds, choosing among `gte`, `gt`, `lt` and `lte`, for example `created_at.gte=2026-06-01T00:00:00Z`. Results arrive newest first under the default `order_by=created_at`. The exporter may raise `limit` from its default of 100 to as much as 500, and it sends each `next_page` token back as `page` until `next_page` is `null`.

**Project grouping allows for nulls.** `claude_project_id` begins with `claude_proj_`, or with `chan_` in the new projects experience. A `null` value can mean that the session is not in a project, or that it remains after its project in the new projects experience was deleted.